Diego, a solo developer making a virtual classroom in Unity, has spent twenty minutes clicking through Zoom Marketplace. He is hunting for the web address his app should call to get a token, and he cannot find it.

He is looking in the wrong place. According to the Video SDK Unity reference in the Zoom Plugin (a partner-built Claude plugin in the GitHub repository anthropics/knowledge-work-plugins), that address goes in `VIDEO_SDK_TOKEN_ENDPOINT`. The variable is required and holds the URL from which the Unity app fetches its token. Under where to find it, the reference says "Your backend deployment config".

The Marketplace path in the reference applies to `ZOOM_VIDEO_SDK_KEY` and `ZOOM_VIDEO_SDK_SECRET`. The endpoint is Diego's own, since the token should be backend-generated. He opens his backend's deployment config, takes the URL that serves tokens, and sets `VIDEO_SDK_TOKEN_ENDPOINT` to it.